Fine-grained control over Claude API prompt caching comes from moving the `cache_control` property. At the top level of `client.messages.create`, it gives the recommended automatic behavior, which caches the last cacheable block. Placed on a particular content block, it reflects the developer's own choice instead. A TypeScript developer who needs that precision uses the second placement, which is called manual cache control.

```typescript
const response = await client.messages.create({
  model: "claude-opus-5-6",
  max_tokens: 16000,
  system: [
    {
      type: "text",
      text: "You are an expert on this large document...",
      cache_control: { type: "ephemeral" },
    },
  ],
  messages: [{ role: "user", content: "Summarize the key points" }],
});
```